Enabling, updating, listing or deleting SIP phones through the Zoom API is tied to OAuth scopes that always carry an `:admin` or `:master` ending, as the partner-built Zoom plugin for Claude records them. The eight scopes, in the order enable, update, list, delete, are:

```
sip_phone:write:sip_phone:admin
sip_phone:write:sip_phone:master
sip_phone:update:sip_phone:admin
sip_phone:update:sip_phone:master
sip_phone:read:list_sip_phones:admin
sip_phone:read:list_sip_phones:master
sip_phone:delete:sip_phone:admin
sip_phone:delete:sip_phone:master
```

They make up the SIP Phone table of the plugin's granular scopes reference in anthropics/knowledge-work-plugins.